**Since Zoom writes the Video SDK recordings into my bucket, I figure hardening the S3 side is still my job. Correct, and what's recommended?**

Correct: with Zoom Video SDK BYOS (Bring Your Own Storage), the recording files sit in your Amazon S3 bucket and are managed by you and AWS. The BYOS guide in the partner-built Zoom plugin of Anthropic's knowledge-work-plugins repository includes three practices for that side among its security best practices. Enable S3 encryption, using either SSE-S3 or SSE-KMS. Turn on bucket versioning for recovery. Audit your IAM roles regularly for least privilege, meaning each role holds only the permissions it needs.